**Q: Whose job is ZDR eligibility for my platform's customers, mine or Anthropic's?**

That depends on what Anthropic has told you. Two paths exist when you offer zero data retention (ZDR) to end customers, the customers who use Claude through your product or platform, as part of a Claude API user profiles setup. On one, you check which end customers are eligible yourself. On the other, your end customers apply to Anthropic for ZDR and you don't check them. The second path applies if Anthropic told you that your end customers apply that way. The ZDR step of the setup concerns promptable offerings on certain models and involves accepting terms that cover your end customers' traffic.